With a hackathon deadline hours away, a student building a plant identification helper has her functions written: one looks up a species and another returns care tips. What remains is the code that spots Claude's request for a function, calls it, packages the output and sends another request.

The tool runner in Anthropic's SDK takes over that part. Her functions are client tools, which run in her own application. Handled manually, each call means reading a `tool_use` block from Claude's response, running the operation, and sending a follow-up request with a `tool_result` block so Claude can answer.

Using the tool runner, she skips writing this round trip. The SDK runs her tools and sends their results back to Claude automatically. She still supplies the species and care functions themselves.